**A Go retry loop that doubles the length allowance**

Whenever a generated maintenance manual gets cut off, a factory-software developer's Go service continues it with twice the output allowance. The service uses the Go SDK with prompt caching on Claude Models on Google Cloud (Google managed).

Continuing a stopped turn with a token is what Resumable Messages does (beta, header `resumption-2026-10-08`), and `max_tokens` is normally among the fields a resuming request may change. With prompt caching on this platform, though, Python, Go, Java, and PHP SDK users should keep it the same from the first request of the turn to the last. The developer should drop the doubling and fix one `MaxTokens` value. The name is `max_tokens` in Python, `maxTokens` in PHP, and `.maxTokens()` in Java.

For these four SDKs, this replaces the platform's other instruction, which is to put `messages` before `resumption` and any top-level field that changes during the turn.